Three endings make a streamed Claude turn unsafe to continue from: the token limit was reached while the turn held a tool call, the turn was a refusal, or schema enforcement failed. The TypeScript beta tool runner in `@anthropic-ai/sdk` versions below 0.121.0 still executes the tools of such a turn. The guard belongs in the outer loop, right after the turn's events are read, and it inspects `stop_reason` on the result of `finalMessage()` for `max_tokens`, `refusal` and `schema_enforcement_failed`.

```typescript
const message = await messageStream.finalMessage();
const hasToolUse = message.content.some((b) => b.type === "tool_use");
console.log(message.stop_reason, hasToolUse);
```